A litigation operations manager at a mid-sized firm has paralegals checking court websites by hand for every open case, and she wants to know whether an agent could watch them instead. Anthropic's anthropics/claude-for-legal repository on GitHub includes a template for this called `docket-watcher`, which monitors court dockets for matters in the active litigation portfolio. It is a cookbook for a Claude Managed Agent, meaning an agent that a platform team deploys behind its own workflow engine through `POST /v1/agents`. The template shares its source with the `docket-watcher` agent in the litigation-legal Claude Code plugin, so the same agent is available on either surface. She should budget time for setup, because the cookbook is a starting point. It will not work in production until her team adapts it by setting the connector URLs, loading the portfolio, configuring jurisdiction rules, wiring delivery and setting a schedule.